An analyst's finance assistant checks employee budgets one at a time, and each lookup costs another trip through the model. With a dozen people to check, the wait is long.

Programmatic Tool Calling (PTC) on the Claude API fits this case: Claude writes code that calls tools in the Code Execution environment, and a single script can trigger several calls in one response. In the November 2025 Claude Cookbook example, a Python notebook, `claude-sonnet-4-6` wrote this:

```python
exceeded_ids = ['ENG001', 'ENG003', 'ENG007']
budget_tasks = [
    get_custom_budget({'user_id': emp_id})
    for emp_id in exceeded_ids
]
budget_results = await asyncio.gather(*budget_tasks)
```

The `asyncio.gather` call over three employee IDs produced three `get_custom_budget` Tool Use blocks, all in one assistant message whose stop reason was `tool_use`. An application that uses PTC should therefore expect more than one Tool Use block per message.